**Incremental sync misses project tag edits**

*I refresh Claude Enterprise projects from the Compliance API whenever `updated_at` moves. Someone changed a tag and my sync never noticed. How should I catch these?*

`updated_at` isn't a dependable signal for tags, because editing a project's tag might leave that timestamp untouched. Watch the Activity Feed for the `claude_project_tags_updated` activity instead.

The activity is limited in what it reveals. It gives the IDs of the tag keys that changed, and it never includes a key's text or any value. For current values, call Get project details and read its `tags` object. To see the text of a key named in the activity, get the tag key by its ID with an Enterprise Admin API key that has the `read:project_tags` scope.